**I was about to generate job UUIDs for my Claude background tools**

*Old habit from queue systems: every job gets its own UUID. In an async tool loop on the Messages API, do I need that plus a mapping back to Claude's call?*

The `tool_use_id` of the call already serves as that key. The running result, which says that work has started, and the final result you send later both carry that one ID. Anthropic's Python example therefore keys its two tracking dicts by it: `running` holds futures and `packages` holds package names.

```python
running: dict[str, futures.Future[str]] = {}
packages: dict[str, str] = {}

packages[tool_use_id] = package
running[tool_use_id] = executor.submit(run_tests, package)
```

When a future finishes, its dict key becomes the `tool_use_id` of the final `tool_result`.